**I keep seeing "Sight Reading" in the Claude marketplace. What is it, exactly?**

Sight Reading is a plugin in the Claude marketplace that produces new piano sight-reading exercises on demand. You pick one of six levels, which run from first lessons up to intermediate playing. The exercises are engraved, meaning set as proper music notation, and you get them as a PDF you can print, along with playback so the exercise can be heard. The plugin also writes lesson plans for any piece. To use it, you add it to Claude from its marketplace listing.